**Three kinds of visual input to Claude, compared by who handles the resize**

Claude's coordinates are pixel positions in the image it processed. How you line them up with your own copy depends on how the picture entered the Claude API.

| Input | Larger than the model's limits | Getting usable coordinates |
|---|---|---|
| Image block in a Messages request | Resized by default; rejected if the block sets `"oversized_image": "error"` in `transformations`; validation error beyond the request limits | Pre-resize, or rescale afterward from the known upload size |
| Screenshot or zoom image in a `tool_result` for the computer use or browser use toolsets | Validation error, with no resizing | Resize in your application, then scale coordinates up to the screen's dimensions |
| PDF upload | Pages are rasterized server-side at dimensions you don't control | Rasterize the pages yourself and pre-resize them |

The first row is the only one with a choice. Pre-resizing is the most reliable route, but it is closed when the image arrives from an upstream system that you can't modify. In that case you let Claude shrink the image, calculate the size it was shrunk to, and convert the returned pixels into normalized coordinates or positions on the original.

For the second row, the API will not do the shrinking. An agent that returns a raw, oversized capture gets an error, so the resize step belongs in the code that builds the `tool_result`, and the matching scale-up belongs in the code that performs the action.

PDF uploads cannot use the after-the-fact calculation at all. Its required input is the pixel width and height of an uploaded image, which you do not have when the upload is a PDF.